**Anatomy of a `"type": "custom"` tool file for `ant apply`**

`"type": "custom"` opens the definition of a custom tool that `ant apply` (`ant` CLI 1.30.0 or later) can load from a file. The example below, `agents/tools/get_ci_status.json`, also supplies a `name`, a `description` and an `input_schema` with one required integer:

```json
{
  "type": "custom",
  "name": "get_ci_status",
  "description": "Get the CI status of a pull request",
  "input_schema": {
    "type": "object",
    "properties": {
      "pull_request": {"type": "integer"}
    },
    "required": ["pull_request"]
  }
}
```

A Claude API agent file located in `agents/` includes it by listing `./tools/*.json` under `tools`.